**Timeline: One Patient Resource from Creation to Deletion**

This sequence traces an imagined client through a FHIR server built to the fhir-developer skill in Anthropic's Claude for Healthcare plugin. Every response carries `Content-Type: application/fhir+json`, as the skill's checklist requires.

**First, discovery.** The client calls `GET /metadata` and receives the CapabilityStatement.

**Second, a conditional create.** Creation follows the pattern `POST /[ResourceType]`, so the client posts to `/Patient` and adds a header holding a search criterion:

```
If-None-Exist: identifier=http://mrn|12345
```

Nothing matches, so the server creates the resource and answers 201 Created with a `Location` header in the form `/Patient/{id}`. Had a match existed, the server would have returned that existing resource with 200.

**Third, a read.** `GET /[ResourceType]/[id]` fetches the record. The resource includes `meta.versionId` and `meta.lastUpdated`, and the `ETag` header takes the form `W/"{versionId}"`.

**Fourth, a guarded update.** The client sends `PUT /[ResourceType]/[id]` with `If-Match: W/"1"`. The skill calls this optimistic locking: if the value does not match, the server replies `412 Precondition Failed`.

**Fifth, a search.** A request shaped as `GET /[ResourceType]?param=value` comes back as a Bundle with `type: "searchset"`. Bundles also travel in the other direction, since `POST /` is where a client submits a transaction or batch.

**Last, removal.** `DELETE /[ResourceType]/[id]` deletes the resource, and the server returns 204.